`claude-bedrock`, the Amazon Bedrock example job for Claude Code GitLab CI/CD (beta), runs in the image `node:24-alpine3.21` and triggers on the rule `$CI_PIPELINE_SOURCE == "web"`. It sets two job variables: `CLAUDE_CODE_USE_BEDROCK` to `"1"` and `AWS_REGION` to `"us-west-2"`. The relevant lines of `.gitlab-ci.yml` are:

```yaml
claude-bedrock:
  stage: ai
  image: node:24-alpine3.21
  rules:
    - if: '$CI_PIPELINE_SOURCE == "web"'
  variables:
    AWS_REGION: "us-west-2"
    CLAUDE_CODE_USE_BEDROCK: "1"
```